Consider an app that runs Claude Sonnet 5.5 at `medium` effort and accepts two kinds of uploads: charts and technical drawings. After the developer adds a tool to crop, zoom, or run code on images, chart readings should improve, because charts benefit at any level. Drawing readings won't, since `medium` sits under the threshold for that input. To see a gain on drawings, the developer raises effort to at least `high`, and the tools help most at `xhigh` and `max`.